Changing key events, custom dimensions and metrics, audiences or data streams in Google Analytics 4 (GA4) is one kind of task that can be handled through Markifact in Claude. Reading GA4 reports, funnels and real-time data, or running a tracking audit, is another. Both kinds belong to a skill named google-analytics, which comes with the Claude marketplace plugin Google Analytics by Markifact.